A Claude model can refuse to turn thinking off while allowing up-front thinking to be turned off. On such a model, sending `thinking: {type: "disabled"}` produces a 400 error, whereas `thinking: {type: "between_tools"}` is an accepted setting. The Models API exposes the split by reporting `thinking.types.disabled.supported` as `false` and `thinking.types.between_tools.supported` as `true`. One model with exactly this pair of values is Claude Sonnet 5.5.